**What happens when I click Open Claude Console in the Google Cloud console? Will I need to log in to Anthropic separately?**

A separate Anthropic login isn't part of it. With Claude Models on Google Cloud (Anthropic managed), the button on the Claude page turns into **Open Claude Console** once your Anthropic organization is active. Click it, and Google Cloud checks your IAM access, then redirects your browser to `platform.claude.com`, where you're already signed in to the new organization. Among the predefined roles, only `roles/claude.admin` on the project passes that check. Google might also ask you to allow the Claude Console.

A label reading **Finish Setup** means something different: the organization exists, but its setup is incomplete. An administrator has to finish the organization details form.